Omitting `thinking` (`Thinking` in C# and Go) is valid on Claude Sonnet 5.6, but its meaning depends on the model. On Claude Sonnet 4.6, Sonnet 4.5, Sonnet 4 and Haiku 4.5, a Messages API request without the field runs without thinking. On `claude-sonnet-5-6`, the same request runs with thinking and returns no error, so nothing flags the change during migration. This Python call shows the case:

```python
client.messages.create(
    model="claude-sonnet-5-6",
    max_tokens=4096,
    messages=[{"role": "user", "content": "..."}],
)
```